Someone reading project tags with an SDK or with the `ant` CLI has no beta header to write, because those tools send it automatically. A raw request, such as one made with curl, must include it each time it calls the Claude Admin API's Get Project Tags endpoint, which eligible Claude Enterprise organizations can use in beta. The required line is `anthropic-beta: ce-project-tags-2026-10-09`.